The `/clearance` skill in Anthropic's ip-legal plugin (claude-for-legal repository) has a rule for vague answers during trademark intake. If the user describes the goods or services as something like "AI tool" or "platform," Claude is told to push back once, with this prompt:

> Give me the actual thing a customer sees — is it a consumer mobile app, enterprise API, physical product, service? The classes turn on this.

The classes meant here are the Nice classes, the international trademark classes used for the search.